**Generating a catalog of agents and their versions**

An online chess school publishes a weekly internal report showing which coaching agents exist and how many revisions each has gone through. Today a developer copies that list by hand, and she wants a script to do it with the narrowest predefined role available.

On Claude Models on Google Cloud (Anthropic managed), where Google Cloud IAM controls access, two read-only permissions cover the job:

```
GET /v1/agents                       agents.list
GET /v1/agents/{agent_id}            agents.get
GET /v1/agents/{agent_id}/versions   agents.get
```

One permission, `agents.get`, serves both a single agent and its versions. All three predefined roles contain `agents.get` and `agents.list`: `roles/claude.admin`, `roles/claude.user` and `roles/claude.viewer`. The report script therefore works with `roles/claude.viewer`, granted on the Google Cloud project. The school's developers who already hold User or Admin can run the same calls without any extra grant.